Once wallets have been onboarded into TRES Finance, and before their balances are validated, their on-chain data has to be collected: balances pulled, wallets synced and on-chain data refreshed. TRES names this collection a "Commit". In the TRES Finance plugin for Claude Code, the skill that triggers it is `tres-data-collection-commit`, the onboarding step between `tres-wallets-upload` and `tres-asset-balance-validation`.